**Why enabling computer use takes so little schema**

A developer turning on computer use for Claude does not have to write out every mouse, keyboard, screenshot and scrolling capability by hand. The full, detailed specification of those interactions is produced automatically, out of the developer's sight, from a short description included in the request. That short description is the special tool schema for computer use, and it is the only schema the developer sends for the computer tool.